A clinic student who needs an appointment confirmation, a document request or a brief status update for a client selects the letter type with a single word after the command. The words are `appointment`, `doc-request` and `update`, and the command belongs to the `client-letter` skill in the legal-clinic plugin of Anthropic's GitHub repository anthropics/claude-for-legal. Asking for a document request letter looks like this:

```
/legal-clinic:client-letter doc-request
```

An appointment confirmation is requested with `/legal-clinic:client-letter appointment`.